A computer science student named Tomás has picked his first open-source contribution, but he cannot push to the original project and has nothing on his machine yet. He needs his own working copy with dependencies and credentials in place.

For Claude Code Base Action, a GitHub Action that runs Claude Code inside GitHub Actions workflows, the contributing guide gives three setup steps. Tomás first forks the repository on GitHub and clones his fork, putting his own account name where `your-username` appears. Next he installs dependencies with Bun, the runtime the project lists as a prerequisite. Finally he exports his Anthropic API key, which is needed for testing.

```bash
git clone https://github.com/your-username/claude-code-base-action.git
cd claude-code-base-action
bun install
export ANTHROPIC_API_KEY="your-api-key-here"
```

The placeholder `your-api-key-here` is replaced with his real key.